An operator whose Kubernetes cluster isn't on Google Cloud's managed service can still deploy self-hosted Claude Managed Agents. Two things need adjusting: what the cluster must have beforehand, and a small number of chart values. The install steps themselves carry over unchanged from the walkthrough written for Google Kubernetes Engine (GKE), whose starting point is an empty cluster and whose end point is a first session that executes a tool in a sandbox pod.